# Glossary: Claude Tag terms in the Anthropic Terraform provider

**Beta header.** The Claude Tag API is in beta under `experimental-claude-tag-2026-10-21`. Terraform users never set it, since the provider attaches it to requests.

**Bundle target.** The link that attaches a Bundle to a Slack channel or workspace, managed by `anthropic_beta_claude_tag_bundle_target`. The Bundle itself can be created in claude.ai; the provider has no resource for that. Four data sources read this area: `anthropic_beta_claude_tag_bundle` and `anthropic_beta_claude_tag_bundles` for one Bundle or the organization's Bundles, and `anthropic_beta_claude_tag_bundle_target` and `anthropic_beta_claude_tag_bundle_targets` for one target or a Bundle's targets.

**Channel resource.** `anthropic_beta_claude_tag_slack_channel`. It sets a channel up, holds its settings and removes it. Its `slack` argument carries the workspace and channel IDs that Slack assigns.

**Claude Enterprise organization.** The only kind of organization that can use the Claude Tag API. The provider authenticates with an Enterprise Admin API key belonging to it.

**Multiple identities.** The provider feature for managing more than one organization. A Claude Console organization is distinct from a Claude Enterprise organization, and each gets a provider block of its own.

**`organization_id`.** The provider argument for the Enterprise organization's ID. To find it, make that organization active in claude.ai and read **Organization ID** on the **Settings > Account** page.

**Organization pin.** The check that halts the provider when the supplied key comes from a different organization.

**Workspace resource.** `anthropic_beta_claude_tag_slack_workspace`, covering a Slack workspace's Claude Tag settings and addressed by the `slws_` ID in `id`. It can't connect a workspace, a step available in claude.ai. The similarly named `anthropic_workspace` manages a Claude Platform workspace instead.